A revenue cycle manager has a growing stack of rejected claims. She looks through Anthropic's healthcare plugin for help sorting them and writing letters to contest them, and the plugin's own skills table shows nothing for either job.

The README of the Claude for Healthcare plugin explains how new pieces arrive: components are added to the plugin as they pass internal evals, meaning internal evaluations. It named three as coming next: appeal letters, coding validation and denial-backlog triage. Two of those match her needs, appeal letters for contesting rejections and denial-backlog triage for sorting the stack. The README presented all three as upcoming components, not as skills already listed in its table of eight, which includes `prior-auth` and `icd10-cm`. The plugin is experimental and under active development.